**Earlier sessions missing after signing in to another organization**

Past sessions can vanish from view in Claude Desktop after a user signs in again with a different Claude Console organization, although the app hasn't deleted them. Claude Desktop files sessions and other local data under whichever organization the sign-in belongs to, unless `deploymentOrganizationUuid` is set. Adding that key to a device that already has such data can hide it in the same way, again without deleting the sessions. Consider this before asking a user to switch organizations.